Because a clinic's case analysis memo is meant to hold the law student's own thinking, a tool that helps draft it can supply structure while leaving conclusions unwritten. Anthropic's anthropics/claude-for-legal repository takes that position in its legal-clinic plugin, where the memo output is marked with a prominent label telling the student "the analysis is yours." The skill that follows this rule, organizing the memo without concluding anything, is named `memo`.